Two teammates at a recipe-sharing app disagree about how to word a notification. One drafted "Setting approved and enabled" for any record that carries these values:

```json
{
  "action": "attested",
  "status": "accepted_risk"
}
```

The other suspects that this says the opposite of what took place, and she is right.

The record is a Security posture activity from the Activity Feed of the Claude Platform Compliance API. It concerns a security control (a recommended setting or practice) and its attestation (a person's recorded statement about the control). An `action` of `attested` reports that the control had no attestation and one has now been recorded. A `status` of `accepted_risk`, known as Accepted risk, reports that the control is not in place and that the organization accepts the risk.

An accurate message would read: "First attestation recorded. Control not in place; risk accepted."